Halfway through signing up on the Claude Platform on AWS service page, the developer of a property-inspection report writer is prompted to accept something in AWS Marketplace. A large batch of reports is waiting, and skipping the prompt until next week is tempting.

The prompt is for the company's private offer, whose terms come from its Anthropic account representative. During sign-up, the AWS Console looks up any private offer associated with the account and asks the customer to accept it in AWS Marketplace.

Order matters, because discounts cannot be applied retroactively to usage incurred before the private offer is accepted. Reports processed this week, ahead of acceptance, would not get the discount later. The developer should raise any questions about the terms with the Anthropic account representative, accept the offer in AWS Marketplace, and then run the reports.